`ant beta:worker` is the one `ant` CLI command left out of the routing to Claude Platform on AWS, Anthropic-operated access to Claude through AWS infrastructure. The remaining commands go to that service when `AWS_REGION` and `ANTHROPIC_AWS_WORKSPACE_ID` are both set. Since the CLI doesn't throw on a missing workspace ID, the setup should be confirmed explicitly:

```bash
ant auth status
```